**Q: We found a typo in a skill file five minutes after shipping our plugin. If I fix it in claude.ai instead of through the Plugins API, will the fix overwrite the version we just made?**

It won't. In Claude Enterprise, a plugin version is immutable once it exists, and the route that the files take makes no difference. An upload through the Plugins API (`POST /v1/organizations/plugins/{plugin_id}/versions`), an upload in claude.ai and a Git synchronization each produce a new version. Your corrected files therefore get their own version, and the one with the typo keeps its original content. Two fields on the plugin point at versions: `latest_version_id` names the newest, and `served_version_id` names the one that members are served. The history is listed at `GET /v1/organizations/plugins/{plugin_id}/versions`.